# Has the whole rule actually been read?

A hospital system's associate counsel receives a digest covering dozens of agency items and is about to brief her boss. She needs to know whether each document was read cover to cover.

It was not, and the reg-feed-watcher skill in the regulatory-legal plugin of Anthropic's claude-for-legal repository says so. Reading every item in full is on its list of things it does not do. Its job is to classify and enrich. Classifying assigns each item a materiality tier. Enriching adds a one-line summary, a note on why the item might matter, a source link and any effective date or comment deadline, for items above the FYI tier.

Deep reading, the skill states, "is for the items that survive the filter." She should treat the digest as a sorted shortlist, with close reading still to come for the items that made the cut.